**Where the refresh token and client secret go in a Managed Agents vault credential**

A Ruby developer registering an OAuth login for an MCP server in a Claude Managed Agents vault has several values besides the access token. The provider's token URL, such as `"https://slack.com/api/oauth.v2.access"`, becomes `token_endpoint`. Permissions like `"channels:read chat:write"` become `scope`. The client identifier goes in `client_id` and the refresh token in `refresh_token`. The client secret sits one level deeper, as in `token_endpoint_auth: {type: "client_secret_post", client_secret: "abc123..."}`. All of these are grouped under `refresh`, within the `mcp_oauth` `auth` hash passed to `client.beta.vaults.credentials.create`.